The clinical-trial-protocol-skill from anthropics/life-sciences, which generates clinical trial protocols for medical devices or drugs, is designed to handle user interruptions. All progress is saved in waypoint files, the JSON and markdown files kept in the `waypoints/` directory. A user can resume at any time by restarting the skill. On restart, the workflow automatically detects which steps are already completed and continues from the next one.